At a logistics company, the security lead keeps sending reminders that employees should use Claude only from the depots or the corporate VPN. Reminders don't enforce anything, and he wants the rule applied at the network level, on top of normal sign-in.

IP allowlisting fits this need, provided the company is on a Claude Enterprise plan, the only plan that offers it. The feature lets Enterprise administrators control which IP addresses can access Claude through their organization, so requests can only be made from approved network locations. It serves as an additional layer of security. To start, he gathers the CIDR address ranges of every depot and VPN exit point and sends them to his Anthropic Contact or Anthropic Support. Artifacts shared outside the organization aren't limited by the allowlist.